**From channel notes to channel instructions**

Instructions outrank memory, so a job that Claude is performing well belongs in the channel's instructions, which are reached from the Configure link. It does not start there. The team begins by writing down its standard process and handing it to Claude while automatic replies (replies without an @-mention) are on, and Claude stores the job in the channel's notes. Moving it into the instructions comes after it runs the way the team wants. That sequence is how Claude Tag is given a standing responsibility.